Mei, a backend developer, has been handed a project built on a framework that she has never used. She needs to learn it, decide how to structure the service, and then ship working code.

Anthropic described this kind of workflow when it announced premium seats for the Claude Team and Enterprise plans on August 20, 2025. A premium seat includes both Claude and Claude Code, Anthropic's coding agent. In Anthropic's examples, developers research unfamiliar frameworks through interactive chats with Claude, then implement production-ready code using Claude Code in their terminal. They can also explore architectural approaches and evaluate trade-offs in Claude conversations, then switch to Claude Code to build the chosen architecture. For Mei, the learning and the design decision happen in chat, and the building happens in the terminal.